A person using the Claude mobile app can't yet send email invites to a chat from there and has to go to claude.ai on the web to do it. Reading is less restricted: any device can open a chat that someone else has shared. The choice of plan doesn't block the feature either, since Free, Pro, Max, Ultra, Team and Enterprise all support sharing a Claude chat with specific people.